Advice about what to do is different from having it done. In one mode of the Claude desktop app, Claude acts with your tools directly, gathers context from the email, calendar, messaging, drive and CRM apps you've connected, and both reads from and saves completed outputs to the folder you chose. Operating inside your environment like this is how Claude Cowork works.